Consider an agent whose tool returns a web page containing text dressed up as an instruction from the application. If the app's real instructions also travel as tagged text within user turns, the forged and the genuine versions arrive through the same kind of content. An operator channel that cannot be spoofed avoids this prompt-injection risk, and in the Claude API that channel is the `role: "system"` message appended mid-conversation to `messages[]`. It caches the same way as the user-turn `<system-reminder>` text it replaces, and it depends on model and platform support (Claude Sonnet 5 lacks it).